**Q: Claude Sonnet 5.6 on Vertex AI keeps giving us 529s on calls with a JSON output schema. I've always read 529 as "the service is busy, nothing to do with us." True here?**

Not necessarily. For Claude Sonnet 5.6 and Claude Opus 5.6 on Vertex AI or Amazon Bedrock, a 529 can mean that your organization has used up its share of time for compiling JSON output schemas. The error code for that condition is `schema_compilation_rate_limit_exceeded`, and on the Claude API the same condition is a 429.

So your own traffic may be the cause. On those two platforms the error is more likely even when you use a single schema, which means that trimming your schema count may not be enough. Send requests more slowly.